# Checklist: Claude Tag channel inventory for a Slack Enterprise Grid

Use this list when a Claude Enterprise organization that connected a Slack Enterprise Grid needs the Claude settings of its channels from the Claude Tag API, which is in beta.

**Confirm the tool**
- [ ] The aim is to see what applies in channels today. If the aim is to check channels against configuration that your organization maintains, sync settings from version control instead of auditing.

**Request effective values**
- [ ] Each workspace and channel call sets `include_inherited` to `true`, so that a channel's settings come back combined from the channel, its workspace and the organization-wide Slack defaults.
- [ ] The name matches the SDK language: `includeInherited` in Java and PHP, `IncludeInherited` in C# and Go.

**List everything**
- [ ] List Slack Workspaces has been called.
- [ ] List Slack Channels has been called for each workspace, using Slack's ID for that workspace rather than the `slws_` ID. It sits in `slack.workspace_id` (Java `slack.workspaceId`, PHP `slack.workspaceID`, C# and Go `Slack.WorkspaceID`) and resembles `T01ABCD2EFG`.
- [ ] The channels stored under the Grid's ID have been listed as well. The per-workspace lists alone do not complete a Grid audit.
- [ ] No list was cut short; all pages were read.

**Spot-check one channel**
- [ ] Its `slch_` ID came from a lookup by Slack ID, with the Grid's ID tried too.
- [ ] When the lookup found nothing, the workspace was read with inherited values in its place.
- [ ] For a channel shared across Grid workspaces, the result was treated with caution, because Claude might use only the Slack defaults there, whatever the API returns.